Diego moves his university lab's meeting bot to an Ubuntu machine. It compiles, then crashes with a segmentation fault at the moment it tries to authenticate.

The Meeting SDK Linux reference in the Zoom plugin, a partner-built plugin in anthropics/knowledge-work-plugins, lists this problem as "Segmentation Fault on AuthSDK". It names the cause as an OpenSSL version incompatibility: the Zoom Meeting SDK needs OpenSSL 1.1.x. Its fix for Ubuntu downloads the `libssl1.1` package from security.ubuntu.com and installs it with `sudo dpkg -i`:

```bash
cd /tmp
wget http://security.ubuntu.com/ubuntu/pool/main/o/openssl/libssl1.1_1.1.1f-1ubuntu2.20_amd64.deb
sudo dpkg -i libssl1.1_1.1.1f-1ubuntu2.20_amd64.deb
```

The file, `libssl1.1_1.1.1f-1ubuntu2.20_amd64.deb`, supplies a 1.1.x release. These commands are given specifically for Ubuntu, which matches Diego's machine, so he can run them and try the bot again.